Gene detection, or genes per cell, counts how many genes have at least 1 count in a given cell. In the scverse quality control guidelines that ship with the single-cell-rna-qc skill of Anthropic's bio-research plugin, the typical range is 200-5,000 genes per cell. The measure correlates strongly with count depth, the total UMI/reads per cell. Low values indicate poor capture, and the guidelines flag very low values, under 200 genes, as suggesting technical failures.